`dashboard_zr:read:admin` is a Zoom classic OAuth scope with the description "View all users' Zoom Room usage statistics and information". It belongs to the Dashboard group in the classic-scopes reference of the partner-built Zoom plugin for Claude, kept in the GitHub repository anthropics/knowledge-work-plugins. Three APIs are associated with it: List Zoom Rooms, Get Zoom Rooms details and Get top 25 issues of Zoom Rooms.